A school-scheduling app in Ruby has used Claude for a while on a 1.x release of the `anthropic` gem. The developer wants its requests on Claude API version `2026-10-21` and has been installing minor updates, hoping that one of them makes the switch.

Every request to the Claude API uses an API version. With the Anthropic Ruby SDK, that version is the one that was current when the SDK's major version was released. Updates inside the same major version therefore leave it unchanged, and the way to move to a newer API version is to upgrade to a new major version of the SDK.

Ruby SDK version 2.0.0 is the first to use `2026-10-21`, so the scheduling app has to move from 1.x to 2.0.0 to get it. The guide Migrating to API version 2026-10-21 explains how to upgrade.